When 300 contracts are spread over many agents in Claude Managed Agents (beta), every agent works with one set of files while keeping a conversation history of its own. The agents belong to a workflow run, the execution of an agent-written program, and each has a separate thread. If the session mounts a memory store, its files are among the shared ones. For MCP servers, an agent that the workflow defines (an inline agent) relies on credentials resolved by the session. The place where all these threads work is the session's sandbox.